# Model catalog notes: Claude Models on Google Cloud (Anthropic managed)

Five model families are offered on Claude Models on Google Cloud (Anthropic managed), the Claude API run by Anthropic and reached through a Google Cloud project. Every ID below is the same string that the Claude API uses.

| Family | Model IDs | Status note |
| --- | --- | --- |
| Claude Fable (5.2, 5.1, 5) | `claude-fable-5-2`, `claude-fable-5-1`, `claude-fable-5` | |
| Claude Mythos (5.2, 5.1, 5) | `claude-mythos-5-2`, `claude-mythos-5-1`, `claude-mythos-5` | Limited availability |
| Claude Opus | `claude-opus-5-6`, `claude-opus-5-5`, `claude-opus-5`, `claude-opus-4-8`, `claude-opus-4-7`, `claude-opus-4-6`, `claude-opus-4-5-20251101` | Claude Opus 4.5 is deprecated |
| Claude Sonnet | `claude-sonnet-5-6`, `claude-sonnet-5-5`, `claude-sonnet-5`, `claude-sonnet-4-6` | |
| Claude Haiku | `claude-haiku-5-5`, `claude-haiku-4-5-20251001` | |

Only two IDs carry a date suffix: those of Claude Opus 4.5 and Claude Haiku 4.5.

Deprecation dates come from the Claude API's lifecycle schedule, which this offering follows. A listing in the catalog doesn't settle access, though. When your Anthropic organization lacks access to the model that a request names, the response is a 404 `not_found_error`.

The ID goes in the `model` parameter. This call uses the beta Python client, which resolves your Google credentials, and assumes that the project and workspace ID are set as environment variables:

```python
from anthropic import AnthropicGoogleCloud

client = AnthropicGoogleCloud()

message = client.messages.create(
    model="claude-opus-5-6",
    max_tokens=1024,
    messages=[{"role": "user", "content": "Hello, Claude"}],
)
print(message)
```

One check applies to this particular model. If you have a zero data retention (ZDR) arrangement, confirm that it covers Claude Opus 5.6 before you call `claude-opus-5-6`.